A model name copied from a row of the legacy Claude Enterprise usage report can be passed straight back as a filter value with no conversion. After grouping with `group_by[]=model`, a row might show `claude-opus-5-5`, and `models[]=claude-opus-5-5` then narrows the next request to that model. This works because the row's `model` field and the `models[]` query parameter of the Claude API's `GET /v1/organizations/analytics/usage_report` use the same spelling. Access requires a Claude Enterprise plan and an API key scoped to `read:analytics`.